Planning a three-day conference takes an events agency's Claude API agent through venues, speakers, catering and transport in one very long session. The developer wants the server to condense the history and has found two ways of starting that: asking for it, or having it happen at a token count.

Both are forms of compaction, the server-side summarize-and-continue edit. Where a platform offers on-demand compaction, Anthropic's docs prefer it to the token-threshold form. The preference is conditional on availability, so the first step is to check Anthropic's Compaction page for the feature's current status and for the platforms that carry it, then choose on-demand if the agency's platform is among them.

Whichever form is used, compaction pays only in sessions long enough to need it, and the summarization call is billed.